**An extended thinking error caused by a small output limit**

A Claude API request to Opus 4.6 or an earlier model fails if its thinking budget is 10000 while its token limit is only 1000. Raising the limit to 16000 makes the same budget valid, because the limit must be strictly larger than the budget:

```
max_tokens=1000,  budget_tokens=10000  -> error
max_tokens=16000, budget_tokens=10000  -> correct
```

This ordering rule belongs to extended thinking on those older models. The limit is the `max_tokens` parameter, and the budget that has to stay below it is `budget_tokens` in the `thinking` parameter.